Avoiding both a beta header and a deprecated thinking mode narrows the Haiku choice to one model on Microsoft Foundry (hosted on Azure), Microsoft Foundry (hosted on Anthropic) and Claude Models on Google Cloud (Google managed). Claude Haiku 4.5 thinks between tool calls there only in beta, with extended thinking (deprecated) plus `interleaved-thinking-2025-05-14`. The model with Available status for interleaved thinking in the Messages API on those platforms is Claude Haiku 5.5.